About 120 characters is the upper limit for each follow-up prompt, a length chosen so the user can take it in at a glance. Voice matters as well: the prompt is written from the user's side, in conversational first person and as a question, so it could be sent to Claude word for word. Both requirements come from discernment-nudge, a skill that Anthropic keeps in its anthropics/skills GitHub repository for the questions Claude adds after substantive answers.